A developer who has thousands of product reviews to classify with Claude, and who doesn't need each answer right away, can cut the token bill in half by choosing asynchronous processing. The discount is 50% off standard prices and is applied across all token usage. The Claude API feature that offers it is the Message Batches API, which takes ordinary Messages API requests grouped together and is reached at `POST /v1/messages/batches`.